To catch up on RingEX Phone activity over a chosen period, for example the last week, the last 3 days or the last 24 hours, a user can have Claude assemble a brief. That brief is built from recent calls, SMS and voicemail together with contacts, presence and message-store data. Within the RingCentral plugin listed in the Claude marketplace, the skill responsible for it is `communications-brief`.